**SSH sessions that might not start after a Claude Desktop update**

A Code session on an SSH host could fail to start if the computer's Claude Desktop updated before the host had the matching Claude Code. This risk applied where administrators did the host installation themselves or ran their own mirror. Computers on v19.39161.7 (2026-12-21) needed 2.1.354 on the host, those on v19.39161.4 (2026-12-18) needed 2.1.353, and those on v19.39161.1 (2026-12-17) needed 2.1.352. All three used one SSH helper, the version that begins with b1ed95ffed62, which had to be added together with 2.1.352.